**Once my chat starts using usage credits, Claude Science auto-review pauses, right? I don't want it eating my credits.**

It doesn't pause. Auto-review, the check Claude runs on its work after an analysis with code, keeps running when your chat uses usage credits instead of your plan's included usage. Each review and any fix that follows counts toward that usage.

When this happens, a notice appears above the message box. Select **Turn off auto-review** in that notice to stop it. That choice turns auto-review off for all your chats, not only the current one, and it also stops an automatic review that's running in the chat you have open.